For years a job board has defined a fake function whose only purpose is to make the model return parsed résumés as JSON, and it forces that call on every request. A second, real function schedules interviews and is forced in the hope of clean arguments. After a switch to Claude Fable 5.2, both requests fail with a 400 error, since that model rejects forced tool use.

These are two goals, and the Claude Messages API has a feature for each. Leave `tool_choice` at `auto`, which works on every model and lets Claude determine whether to call a tool.

The scheduler needs tool inputs that match its `input_schema`. Strict tool use covers that, and it is turned on with `strict: true` on the tool definition.

The résumé parser needs the response itself in a fixed JSON shape. Structured outputs is the feature for that goal.